# Inheritance with exceptions: how feature support is determined on Anthropic-managed Google Cloud

Claude Models on Google Cloud (Anthropic managed) is a platform that Anthropic itself operates. Its feature set is defined by inheritance: whatever the first-party Claude API supports is the starting assumption, and a short list of features overrides that assumption. Statements about Vertex AI, or about "Google Cloud" in availability notes, refer to Google's Vertex AI, which is a separate platform and the wrong reference for this one.

The overrides take different forms.

An outright gap is the simplest kind. MCP tunnels are not supported on this platform, whatever the first-party API offers.

A supported feature can carry a workaround. Fine-grained tool streaming works here, but if a request that includes `eager_input_streaming` comes back with a 400, the field should be left out.

A conditional entry depends on a documentation page. OpenTelemetry tracing of API spans (destinations) can be relied on only if the API tracing page names Claude Models on Google Cloud (Anthropic managed).

An unconfirmed entry means that support has not been verified in either direction. Managed Agents webhooks and thinking block-binding controls are both in this state. "Unconfirmed" is different from "no": the feature may work or may fail. The procedure is to read the feature's documentation page first. When no such page exists, or the page does not name this platform, the feature should be reported to the user as unconfirmed and tested before an application depends on it.